**Q: Can't I just connect my own login to Claude Tag? I already have access to everything, so it seems faster.**

Don't do that. Always connect a dedicated account for Claude, for example `claude@yourcompany.example.com`, and never your personal login. In Claude Tag, anyone in a channel where the connector applies can use it through Claude. Whatever the connected account can reach is therefore available to every member of those channels. If you connect your own login, everything you can see in that service becomes reachable by those channel members. Create a dedicated account per service, and check where a new connector applies before you add it.